A customer with no Claude Platform organization can still approve an app for Linked billing, a Claude API beta: the approval page's **Set up Claude Platform** option takes them to the Claude Console to create one and then resumes the approval. Creating the organization is not enough for billing to work, though. As long as that organization lacks a billing setup, a request billed to it fails with `user_profile_not_billable`.